**Three links instead of a custom dashboard**

A stationery retailer's operations lead asks a developer to build a dashboard with three panels: how much the product-tagging service uses the Claude API, what that use costs, and how the buying team uses claude.ai. Before writing anything, the developer checks what already exists.

All three views are available. The tagging service runs in a Claude Console organization, the kind used for building with the Claude API. What that organization uses and spends appears in the Claude Console on the **Usage page** (platform.claude.com/spending/api-usage) and the **Cost page** (platform.claude.com/spending/cost).

The buying team belongs to a Claude Enterprise organization, the kind used for Claude apps such as claude.ai. How people use Claude there appears on the **Analytics dashboard** at claude.ai/analytics.

The developer sends the three links, each labeled with the organization it describes.